**Are spend cap changes logged?**

*Both our Terraform job and a few humans edit caps on the Claude apps gateway. Can we tell afterward who did what?*

Yes. Every mutation made through the gateway's admin API writes a row with the before and after state to `admin_audit`, in the same transaction as the change itself. Attribution follows how the caller authenticated. A request with an `x-api-key` is recorded as `admin-key:<id>`, using that key's `id`, so give Terraform, CI, and each automation its own key. A request with a gateway bearer token is recorded as `oidc:<sub>`, the person's stable ID from your identity provider, which makes tokens the better choice for human admins. Read the trail, newest first, with `GET /v1/organizations/spend_limits/audit`.